Nkechi, a QA engineer, set `disableAllHooks` in Claude Code and expected that to stop her repository's `AGENTS.md` from loading. The file still appears among the project instructions.

The file is loaded by agents-md, a plugin built into Claude Code, and no hooks setting or CLI mode turns it off. `disableAllHooks`, `allowManagedHooksOnly` and `--bare` govern settings hooks and installed plugins, not built-ins.

The switch is in `/plugin`, which lists agents-md among the built-ins and lets a person turn it off. With it off, the engine reads `CLAUDE.md` alone. Nkechi could also leave the plugin on and choose `claude-md` in the `/config` row "Project instructions"; in that mode only `CLAUDE.md` is loaded, by the engine, and the plugin adds nothing.